Eligibility for **Replace your own CA** is narrow: this Claude Enterprise MCP tunnel procedure is only for installs where you originally supplied a certificate authority (CA) and its key. Its steps put the CA key in the deployment. On Kubernetes, whoever can read the namespace's Secrets can read that key, and on Docker Compose the same goes for whoever can read `data/`. Create a CA for this tunnel only, and keep your company CA out of the deployment.